A facilities manager responsible for an office's video conference rooms wants an inventory of the rooms and a view of the problems that come up most. His developer asks which Zoom permission is limited to room data.

The match is `dashboard_zr:read:admin`, a Zoom classic OAuth scope (a named app permission) described as "View all users' Zoom Room usage statistics and information". The classic-scopes reference in the partner-built Zoom plugin for Claude, in anthropics/knowledge-work-plugins, gives it three associated APIs: List Zoom Rooms, Get Zoom Rooms details and Get top 25 issues of Zoom Rooms. The first two supply the inventory, and the third supplies the leading issues.

Similar names can mislead here. Get top 25 Zoom Rooms with issues and Get issues of Zoom Rooms are not in this scope's list; among the narrower Dashboard scopes they appear under `dashboard_home:read:admin`.